**Q: Our Java onboarding code creates a user profile, then makes a second call to mark it for Enterprise Frontier Safeguards. Is the second call unavoidable?**

No. On Claude Platform, a single create request can both create the user profile and mark it as eligible for Enterprise Frontier Safeguards (EFS). Add two things: the `platform-efs-attestation-2026-11-05` beta and the attestations field. In the SDK or the CLI, call the beta create method and pass that beta.

The field's name varies by language:

| Language | Field name |
| --- | --- |
| Java, PHP | `policyAttestations` |
| C#, Go | `PolicyAttestations` |
| Default name | `policy_attestations` |

For your Java code, that means the beta create method, the beta name above, and `policyAttestations`.